**I manage a team where some engineers are careful about security and others aren't. What does Anthropic say the Claude Code GitHub action does for a whole team?**

According to Anthropic, the security review GitHub action for Claude Code creates a consistent security review process across an entire team. Once configured, the action automatically analyzes every pull request when it is opened and reviews the code changes for security vulnerabilities. Anthropic describes the result as "ensuring no code reaches production without a baseline security review." That claim comes from Anthropic's August 6, 2025 announcement of automated security reviews in Claude Code.